How widely have a company's developers adopted Claude Code, and how productive are they? On Claude Platform, monitoring both of those is the role of the Claude Code Analytics API. A different request, such as setting the rate limit of one workspace or reading the limits configured at the organization and workspace levels, goes to the Rate Limits API.